**Q: If a smaller task budget makes Claude cheaper, why not keep shrinking it until the bill looks right?**

Because the price in quality keeps rising as you go. A task budget is a token allowance that Claude sees and paces itself against, and tightening it exchanges pass rate for efficiency. In Anthropic's measurements on coding, the exchange was favorable: pass rate fell a few points while cost per task fell by a much larger share.

That penalty grows as the budget tightens, though. Very tight budgets can produce refusal-like behavior, and values under the documented floor are rejected outright. Treat the coding result as directional and find your own stopping point on an eval, one change at a time. The feature is in beta and not on every current Claude model.